A Claude application with a catalog of thousands of tools needs a way to discover the right ones dynamically. Semantic embeddings provide that discovery step and let the application scale to a tool set of that size. Developers facing this problem can follow the November 2025 recipe in the Claude Cookbook named "Tool search with embeddings."